**Variations & Personalization for Etsy: what the plugin contains**

Variations & Personalization for Etsy is a plugin listed in the Claude marketplace. It deals with the choices a buyer makes on an Etsy listing, and these come in two kinds. Variations are options such as sizes, colours and styles, where each combination carries a price and a stock level. Personalization means fields the buyer completes: text, a dropdown or a photo upload. The seller sees the full grid before anything goes to the listing.

The plugin includes one connector and six skills. The connector is Makebox, which connects to mcp.makebox.ai. The skills, each covering one task, are add-personalization, add-variations, change-option-prices, check-options, option-photos and plan-options.

Two of these skills concern the structure of a product's choices. The first, plan-options, plans how those choices should be set up on Etsy. It sorts them three ways: what should be a variation, what should be personalization, and what should be a separate listing. A seller with many sizes, colours or custom choices is the case it is meant for.

The second, add-variations, puts variations onto a listing. Size, colour, material and style are examples of what it can add, and it sets a price and stock for every combination. It applies when a seller wants to add options, sizes, colours or different prices. The difference between the two is that plan-options decides which mechanism suits each choice, whereas add-variations builds the variations themselves.